**The model decides which Bedrock entry applies**

A team that wants Claude Sonnet 4.6 to summarize a conversation without pausing it will not find that model under Amazon Bedrock. The same goes for Claude Sonnet 5.6, Opus 4.6, Opus 5.6, Mythos 5.2 and Fable 5.2. All six appear instead under Amazon Bedrock (bedrock-runtime), reached via the InvokeModel API with the beta in the request body. Claude Mythos 5 is the reverse case: Amazon Bedrock has it and bedrock-runtime does not. These comparisons concern background compaction, a beta feature that requires `compact-2026-09-04`.